Going back to the earliest Claude generations that Anthropic lists means looking for a different title than the later models use. From Claude Haiku 3.5 and Claude Sonnet 3.5 onward, the detailed documentation is called a System Card. For Claude 3 models, the link is https://www.anthropic.com/claude-3-model-card, and for Claude 2 models it is https://www.anthropic.com/claude-2-model-card. Both addresses end in `model-card`, matching their names: the Claude 3 Model Card and the Claude 2 Model Card.